Marcus administers developer tools at an online retailer. Engineers complain that their coding sessions sit in a queue, and he suspects that the machines meant to serve them are crashing and being relaunched in a loop. He wants to check from a browser first.

The company uses a Claude Code self-hosted environment (public beta, Team and Enterprise plans), where runners inside its network pick up cloud sessions. The environment's Activity tab shows the pattern he is looking for:

1. Open the environment on the **Cloud environments** page at claude.ai/admin-settings/cloud-environments.
2. Select **Activity**.
3. Select the **Runners** view.

If new runners keep appearing there and none of them picks up work, the supervisor, meaning the tool that relaunches the runner process, is restarting the runner. The runner's last `[runner:fatal]` or `error:` line then says why it stopped.